Claude writes long property listings for a real-estate dashboard by passing them to a publishing function. Agents watch a preview pane that sits empty for a while and then fills in a single jump, although the TypeScript request is streamed.

The Claude API buffers each tool-input parameter unless told otherwise, so `input_json_delta`, which carries the tool's input in the stream, comes in one burst at the end. Setting `eager_input_streaming: true` on the tool streams the input as it is generated.

```typescript
const publishListing = betaZodTool({
  name: "publish_listing",
  description: "Publish a property listing",
  inputSchema: z.object({ body: z.string() }),
  run: async ({ body }) => `Published ${body.length} characters`,
  eager_input_streaming: true,
});
```

This option form needs `@anthropic-ai/sdk` 0.136.0 or later; earlier releases spread it: `{ ...betaZodTool({...}), eager_input_streaming: true }`. The beta tool runner validates input against the Zod schema and never calls `run()` on input that fails, while unparseable JSON rejects the iteration.